A QA engineer spends evenings reading new Model Context Protocol (MCP) issues and leaving comments asking someone else to triage them. He would rather do the sorting himself and be assigned work directly.

The Member role on the MCP Contributor Ladder (SEP-2148, a Final process proposal created 2026-01-15) covers this. Members receive GitHub organization membership with triage rights and can be assigned to issues and PRs. They can use shortcut approval or review commands on PRs, such as:

```
/lgtm
```

They are also listed in the community membership roster, can create PRs in restricted repositories, and are eligible to be a Working Group Lead or Interest Group Facilitator.

In return, a Member is expected to keep contributing in good faith, respond to assigned issues and PRs, follow the community guidelines and code of conduct, and help onboard new contributors when possible.